**Q: One of our staff lost a phone on the train. She still works here, so can an admin end her claude.ai sessions by API while she stays in our Claude Enterprise org?**

Yes. The Admin API has a sign-out endpoint, currently in beta, that does this:

```
POST /v1/organizations/users/{user_id}/sign_out
```

It signs the member out everywhere and leaves her in the organization. Don't confuse it with this call, which removes the member from the organization:

```
DELETE /v1/organizations/users/{user_id}
```

Member `POST` and `DELETE` endpoints both require an Enterprise Admin API key with the `write:members` scope. If you only know her email address, get the `user_id` first through `GET /v1/organizations/users`, which needs `read:members`.